A partner deciding whether her firm should use Claude asks three questions before a trial run. Will the firm's documents be used to train Anthropic's models? Who decides how long they are kept? And who is responsible for the final work?

Anthropic's Claude for legal teams page answers these under the heading "Built for privileged work." On Team and Enterprise plans, Anthropic doesn't train on customer content by default. On Enterprise, admins set how long that content is retained. A lawyer stays in charge of the work and the judgment. The training statement is tied to those two plans and is a default, and the retention control is described for Enterprise admins. The page also points readers to Anthropic's guidance on privilege and confidentiality.